"What do I actually type?" asks a paralegal at a logistics company. A threatening letter from a former carrier has been saved to disk, and his supervising attorney wants it evaluated with the team's Claude legal plugin.

In the litigation-legal plugin from Anthropic's claude-for-legal repository, the skill for this is demand-received, invoked as a slash command. Its argument hint is `[path-to-incoming] [--slug=custom-slug]`, so he supplies the path to the letter and can add his own slug, the short name used for the demand's folder:

```
/demand-received [path-to-incoming] [--slug=custom-slug]
```

The skill's description also names the everyday requests it is meant for. It applies when a user says "we got a demand letter" or "triage this demand", or shares an incoming demand to evaluate.